**Revoking or issuing an API key in a Claude Console Workspace**

Revoking a key in a Claude Console Workspace can be done in two ways, both found under the ellipsis beside the key: "Disable API key" or "Delete API key". Be careful with deletion, since it is a permanent action with no undo. Issuing a key uses the "Create key" button and asks for a descriptive name. All of this happens on the API keys page at platform.claude.com/settings/keys, after choosing the Workspace in the dropdown to show just its keys.